Which Plugin collections belong to the company, and which are somebody's personal ones? Dmitri, an engineering manager on Claude Enterprise, has been guessing from their names.

List Plugin Marketplaces (`GET /v1/organizations/plugin_marketplaces`) in the Claude Plugins API states it in each marketplace's `owner` object. An organization-owned marketplace includes fields like these:

```json
{
  "name": "engineering-tools",
  "owner": {"type": "organization"},
  "default_installation_preference": "auto_install"
}
```

`default_installation_preference` is the organization-wide setting that every Plugin in the marketplace gets when it has no setting of its own, here `auto_install`. It is null for a member's personal marketplace. Dmitri can also send `owner_type=organization` to list only the organization's marketplaces. The API is for Claude Enterprise organizations only, not Claude Platform (Claude Console) organizations or those with HIPAA readiness enabled.